The server's reminder to a subagent in Claude Managed Agents (beta) addresses a specific case in sessions with async tools: the subagent has read a script's output and then waits without replying to the primary thread. The server can remind it once, and the reminder adds a model request. Separately, the subagent's final reply to the primary thread waits until its turn ends, although the subagent can send a message sooner.